**Who can reach a host and port once it is tunneled**

Claude is not the only party that gains access when an internal server is put behind a Claude Enterprise MCP tunnel. Any process that can reach the proxy gains it too, and the access spans all paths on that host and port, since there is no path in the mapping. Review what else the port serves before writing the one-line mapping that opens it, which is the route, for example `docs: http://docs-mcp.example.corp:8080`.